An operations director at a health insurance company has three problems on her list: old software that is hard to change, multi-step processes that staff handle by hand, and a rising bill for back-office work. She wants to know whether an AI vendor addresses organizations like hers, which pay for care.

Anthropic's contact-sales page for healthcare administration, at claude.com/contact-sales/healthcare-administration, speaks to each item. It says that Claude helps payers modernize legacy systems, build agents for complex workflows, and reduce cost on G&A (general and administrative) tasks. Anthropic describes this help as "powered by AI aligned with your organization's values and compliance requirements."

These are Anthropic's own claims about Claude. To take the question further, the director can go to that page, which invites visitors with the words "Tell us about your use case," and describe her three problems there.